**A new STS call at every refresh, under seven names**

Each refresh of federated Claude API credentials triggers another AWS STS call in those Anthropic SDKs whose identity-token option accepts a token provider. What that Workload Identity Federation option is called depends on the language:

- PHP: `identityProvider`
- C#: `IdentityTokenProvider`
- TypeScript: `identityTokenProvider`
- Go: `option.WithFederationTokenProvider()`
- Java: `IdentityTokenConfig`
- Rust: `.identity_token()`
- Python: `identity_token_provider`